An on-call engineer for a novel-editing service suspected that the backup model was saturated, but a log search for 429 and 529 found nothing. Server-side fallback on the Claude API (beta, `server-side-fallback-2026-07-01`) retries a refusal on another model, and it doesn't pass along that model's 429 or 529 error. When the fallback model is rate limited or overloaded, the response is the previous model's refusal, and no later entry in `fallbacks` runs. The clue is `stop_details.recommended_model`, which names the busy model. In Python, on the parsed JSON response:

```python
if response["stop_reason"] == "refusal":
    busy = response["stop_details"]["recommended_model"]
    if busy is not None:
        log.warning("fallback unavailable: %s", busy)
```

One rate-limit case slips past this check. If a workspace rate limit of 0 blocks the fallback model, the field is `null`.